Hannah, a project coordinator, uses Claude with her company's Microsoft account every day. Most requests succeed, but one kind keeps failing with a permission error even though her organization approved the Microsoft 365 connector long ago. The timing of that approval can be the cause. If an organization approved the connector before Anthropic added a permission to it, any request that needs the added permission fails with a permission error. The remedy lies with the people who administer the setup. Hannah should contact an Owner or her Microsoft administrator and ask them to follow the steps to approve added permissions for the connector, since that approval is what the failing requests lack.